**Repriced or not: reading a fallback retry's billing**

A retry that carries a `fallback_credit_token` in the beta Claude Messages API ends in one of two billing results. In the first, charges are calculated as though the retry model had handled the conversation from the start; the amount shifted may even be zero. This is `{"type": "redeemed"}`. In the second, the price is left unadjusted and a cause is attached, for example:

```json
{"type": "not_applied", "reason": "expired"}
```

Either object is returned in `usage.fallback_credit.status`.